**Languages for Anthropic SDK OpenTelemetry setup**

Anthropic SDK tracing with OpenTelemetry can be set up in Python, TypeScript, C#, Go, Java, PHP, Ruby and Rust, eight languages in total. The feature is stable and lets the SDK emit spans for its requests and for tool uses run by the tool runner. In every one of these languages the opening move is the same: install the Anthropic SDK, or upgrade an existing installation to the latest version.